A studio manager has ended a contract with a scheduling vendor and wants Claude to stop using that vendor's key. He asks whether removing it on Claude's side is immediate and whether it kills the key for good.

Delete Bundle Credential in the beta Claude Tag API removes a credential from a Bundle, along with the access to hosts that the credential provided:

```
DELETE /v1/organizations/claude_tag/bundles/{bundle_id}/credentials/{credential_id}
```

The effect is quick but not instant: Claude Tag ceases sending the credential within about a minute.

Deleting does not revoke the secret at the service, so if he wants the key itself invalidated, that has to happen at the vendor. The deletion is also permanent, with no way to undo it, which makes it worth confirming the `credential_id` before sending the request.